A developer on a plant-care chat app is sorting AWS audit records into two dashboards, one for everyday traffic and one for configuration changes. Her first rule sent every `GET` to the first and every `POST` or `DELETE` to the second, and the configuration dashboard filled up with chat messages.

AWS CloudTrail already supplies this split for Claude Platform on AWS. It classifies each IAM action as either a Data event (a high-volume, data-plane operation) or a Management event (a control-plane operation). The HTTP method does not decide the class. Inference, batch, model, file, skill, user profile, and usage and cost actions are all Data events. `CreateInference` (`POST /v1/messages`) is therefore Data, as are `DeleteFile` (`DELETE /v1/files/{id}`) and `ListAccountCost` (`GET /v1/organizations/analytics/cost`). Routing records by CloudTrail event type puts the app's chat calls on the traffic dashboard.